**Can I get the raw per-call numbers out of an MCP Inspector load test?**

*The summary is nice, but I want to plot latency over time and line it up with my server logs. Is the summary all I get?*

No. In the MCP Inspector CLI, add `--output <path>` to a `--load` run and it writes one NDJSON line (one JSON object per line) for every measured call:

```bash
mcp-inspector --cli <server> --method tools/call --tool-name search \
  --tool-arg query=mcp --load --load-duration 30 --output calls.ndjson
```

That file supports analysis the summary can't do, such as your own histogram, a scatter over time, or a join against server logs. The summary still goes to stdout. Lines appear in the order the calls completed, and calls made during a warm-up (`--load-warmup`) are not written.